Engineers at a game studio run a bug-triage agent on Managed Agents. The hard part is reasoning about why a level crashes; the easy part is sorting hundreds of playtester comments by topic. They would like a cheaper model to do the sorting, and someone proposes changing the agent's model whenever that step comes up.

Changing models in the middle of a session invalidates the prompt cache, so the main loop should remain on a single model. The sorting belongs to a subagent that runs the cheaper model. On Managed Agents, a subagent of this kind is set up as an entry in the `multiagent` roster. With the comment sorter listed there, the sub-task gets the cheaper model, while the triage loop keeps its model and its cache.